**A teammate's old snippet uses `budget_tokens` with Claude Sonnet 4.6. Copy it or rewrite it?**

Rewrite it. `budget_tokens` belongs to `thinking: {"type": "enabled"}` in the Claude Messages API. That setting is extended thinking, where Claude reasons against a token budget, and it is deprecated. If you keep it, `budget_tokens` is mandatory, while `display` and `block_binding` are optional extras (`block_binding` requires the `thinking-binding-controls-2026-08-01` beta).

Claude Sonnet 4.6 takes both `"enabled"` and `"adaptive"`, and on any model that accepts the two, `"adaptive"` is the one to choose. Adaptive thinking leaves it to Claude to determine whether and how much to think, so the budget field goes away:

```json
{"thinking": {"type": "adaptive"}}
```

Claude Opus 4.5 and Claude Haiku 4.5 are a different case, since they reject `"adaptive"` and think only through `"enabled"`.